**Q: We'd like to keep a steady pool of capacity for self-hosted Claude Code. Is there a mode for that, and what's the alternative?**

Fixed mode matches that description. Claude Code self-hosted environments, in public beta as of August 6, 2026, rely on runners, the long-lived processes that pick up sessions and start a Claude Code process for each one. Runners come in two modes, fixed and on-demand. In fixed mode, the organization keeps a set number of runners running, and sessions are distributed across them. The alternative, on-demand mode, uses an orchestrator that starts runners as sessions arrive and stops them when work finishes.